**My shell wrapper has to tell whether a Claude API prompt caching probe failed. Should it parse the printed output?**

The exit code already carries the verdict. A cache probe is a scratch script that sends one representative request to the Claude API twice, byte-identical. It fails when `cache_read_input_tokens` on the second request is zero, meaning that the repeat read nothing from the prompt cache, and it reports that failure by exiting non-zero. In Python, with `second_usage` holding the second response's usage numbers as a dict:

```python
import sys

if second_usage["cache_read_input_tokens"] == 0:
    sys.exit(1)
```

Your wrapper can then branch on the status and keep the printed usage meters for people to read. Get approval before the wrapper launches the probe: each run spends real tokens and may execute the project's tools.